Strict tool use (`strict: true` on Claude API tools) is eligible for zero data retention (ZDR), and its status is qualified. Prompts and Claude's outputs are not stored. Only the JSON schema is cached, for up to 24 hours since last use. Restrictions also apply to Covered Models, so the eligibility is not unconditional across every model that supports the feature.